# Troubleshooting: asking Claude about data handling

These entries cover problems that can come up when you ask Claude, in a claude.ai chat, to explain how shared work is stored and used. The exercise belongs to AI Fluency for Scientists (beta), a Claude Academy course.

**Claude can't open the privacy policy link.**
Two fixes are available when a link such as https://www.anthropic.com/legal/privacy won't open: turn on web search, or attach the document itself.

**You are on a Team or Enterprise plan and aren't sure which document to use.**
Those plans fall under Anthropic's Commercial Terms and Data Processing Addendum, or under an agreement of your institution's own. Your administrator can tell you which applies. Ask first, then give Claude that document in place of the privacy policy link.

**You have answers but no way to check them.**
Ask for citations with a line like this one:

```
For each question, give me a short answer, and cite the specific language from the privacy policy.
```

Locate every quote in the policy afterward, and read the entire section that surrounds it, not just the quoted words. This step is how you validate Claude's answers.

**The policy looks acceptable, but you still don't know whether you may upload your material.**
A privacy policy tells you what the provider does with your material, and that is a separate question from permission. What you can share is decided by your institution, your funders and your data agreements, whose rules may be stricter than the policy.